Owen's infrastructure team runs its own proxy between the Claude apps gateway and the model provider. The proxy routes traffic by a fixed header value, and Owen has been keeping a small extra service alive whose only job is to stamp that header on requests.

The gateway can send such headers itself. Claude Code 2.1.277 (September 18, 2026) added a `headers:` map on Claude apps gateway upstreams, an upstream being a destination to which the gateway passes requests. Its purpose is to send static headers to a proxy you run in front of a provider.

Owen adds a `headers:` map to the upstream that points at his proxy and lists the fixed header names and values in it. The map is optional, so upstreams that need no extra headers can leave it out. The headers are static, which suits his fixed routing value.